The manager of a restaurant group with several locations has lost track of which phone line goes to which automated agent. A customer complained that the downtown number answered with another branch's greeting, and he needs to check the routing.

Vapi MCP, the connector that lets Claude work in a Vapi account, includes phone number management. Claude can see the user's Vapi phone numbers and which agent each one routes to. Its phone number tools include `list_phone_numbers` and `get_phone_number`. He can ask Claude to show all his numbers alongside their assigned agents, then look at the downtown number on its own to see whether it points to the agent he intended. The connector is listed in the Claude marketplace.